Players of a text adventure game see a line describing what the narrator is working out before each scene. The narrator runs on Claude Opus 5.6 with adaptive thinking. The studio is now considering other Claude models for side characters and wonders whether the line depends on that one model or that thinking mode.

The line comes from thinking titles, short status messages that stream while Claude thinks. They work on Claude 4 and later models, with adaptive thinking or with extended thinking. Supported models include `claude-opus-5-6`, `claude-sonnet-5-6`, `claude-haiku-5-5` and `claude-haiku-4-5-20251001`.

The requirements stay the same across models: a streamed Messages API request, `thinking.display` set to `"titles"`, and the `thinking-display-titles-2026-12-01` beta. One platform exception applies. On Amazon Bedrock's `bedrock-runtime` endpoint, Claude 4.6 and earlier models might reject the beta header with a 400 error.